**Our worker kept retrying 429s from Claude all night and none went through, even with almost no traffic. What happened?**

You may have reached your monthly spend cap. On the Claude API, that and a rate limit both return 429 `rate_limit_error`, but a spend-cap 429 goes on failing until access resumes. Limit your retries after any 429.

On the Messages API, the spend-cap error identifies itself with a code inside the `error` object:

```json
"details": { "error_code": "enforced_spend_limit_reached" }
```

Other APIs that return this 429, Claude Managed Agents among them, omit the code. The `message` text is then the only difference between the two causes, and you shouldn't match on it in code, so the retry limit is your safeguard there.